**Q: When Claude Cowork runs a tool, can I tell afterward whether a person actually clicked yes? And is there anything on spend?**

Claude Cowork's OpenTelemetry events cover both questions, on Team and Enterprise plans once an admin has configured an OTLP endpoint (the collector URL).

For human approval decisions, the events show whether each tool action was approved by the user, rejected by the user, or initiated automatically based on existing permissions.

For spend and performance, each API request is recorded with its model, token counts, estimated cost, duration, and any errors returned. The cost figure is an estimate. An API error message can sometimes repeat part of the request that caused it, so filter or redact at your collector if that's a concern.